Keeping a Claude Agent SDK agent's state when it moves from one host to another takes two separate measures. For `CLAUDE.md` memory files and other artifacts in the working directory, you arrange the storage yourself, with something like an object-store sync or a mounted volume. For session transcripts, the mechanism to configure is a `SessionStore` adapter.